A freelance web designer looks after several small clients whose sites, domain names, mailboxes and servers all sit with Hostinger. She already writes her code in Claude Code and would like to handle the hosting work from the same place instead of switching windows all day.

The Hostinger Connector fits that wish. It is a plugin listed in the Claude plugin marketplace for deploying, managing and monitoring Hostinger services directly from Claude Code. Its coverage spans eight areas: Websites, Domains & DNS, Ecommerce, Email, Email Marketing, WordPress, Subscriptions & Payments, and VPS (virtual private servers). With the plugin, she can ship sites and apps, manage domains and DNS, run WordPress and operate VPS servers without leaving her coding environment.